**The per-invocation `model` parameter**

The per-invocation `model` parameter lets Claude choose a model at the moment it starts a Claude Code subagent. On an Agent tool call, the parameter takes a model alias such as `sonnet` or `haiku`. It doesn't take a full model ID like `claude-opus-5-5`, and it doesn't take `inherit`. An alias that Claude passes this way lasts beyond the first run: the subagent keeps it when it resumes and when it receives a follow-up message.